The saas-msa-review skill in Anthropic's commercial-legal plugin (claude-for-legal repository) tells Claude to match each of its seven AI/ML data rights dimensions to a playbook position, which the team's practice profile should hold under `## AI/ML training rights`. Silence on all seven is still a finding, worded as: "The agreement is silent on AI/ML training rights — request an explicit prohibition or a defined carve-out tied to each of the seven dimensions above."